**I thought the `anthropic` provider always discovers new models. Ours doesn't. The only unusual thing in our self-hosted Claude Managed Agents setup is a custom `ANTHROPIC_BASE_URL`.**

That variable is the first thing to check. Discovery on `anthropic` is the usual outcome, not a guarantee: the server finds a model newer than its release by reading the provider's model list. A gateway named in `ANTHROPIC_BASE_URL` might not serve that list, and if the server hasn't found the model, saving an agent fails with `model is not supported`.

You can get around the missing list by adding a model entry to the server's settings, which lets the server use the model without it. Set `effort_default` in the entry so that the model doesn't risk inheriting an earlier model's default effort level, and restart the servers.